A stakeholder at a car-rental company asks why the eval table for their Claude booking assistant leaves a visibly higher score uncoloured. The developer considers adding his own rule to shade any improvement.

The hillclimb renderer is withholding colour on purpose. In the hillclimb/v2 `state.json`, `Variant.paired` holds per-case comparisons against the baseline, keyed first by split and then by metric id:

```ts
paired?: { [split]: { [metric_id]: PairedDelta } },
// PairedDelta
{ mean: number, ci_lo: number, ci_hi: number, n: number, significant: boolean }
```

`significant` means the confidence interval over the per-case deltas excludes zero. The renderer reads that flag to decide whether a cell is heat-tinted, and a delta within noise stays neutral. The numbers remain in `paired` for audit, so the developer can answer the stakeholder with the `mean`, the interval and the case count `n`.